**Q: Solo dev, already living in the `gh` CLI. Can I skip installing the GitHub App for Claude Code cloud sessions?**

Yes. Run `/web-setup` in your terminal. It sends your local `gh` CLI token to your Claude account, and Claude Code cloud sessions can then reach any repository that token can access, with or without the Claude GitHub App installed. It suits individual developers who already use `gh`.

Some limits apply. Organizations with Zero Data Retention enabled or with the HIPAA configuration applied can't use `/web-setup`. On Team and Enterprise plans it stays hidden until an Owner turns on Quick setup. Auto-fix for pull requests and threads in a project still need the Claude GitHub App installed on the repository.